**How the Fibery plugin builds a workspace**

The Fibery plugin listing in the Claude marketplace describes a sequence for building in Fibery. After a user describes how their team works, Claude asks what it needs to know. It then sets up the databases, workflows, views and automations, along with sample data to try them on. The user can ask for changes, for instance a priority field or a board grouped by stage. Once happy with the result, the user can save it as a recipe for the next team.